# How to give Claude Tag access to an AWS service with an access key

These steps create a Claude Tag custom connector that uses the **AWS SigV4** credential type.

1. **Prepare the credential.** Where you can, use long-lived credentials from a dedicated IAM user. Temporary credentials from AWS STS are accepted too, but they expire on their own schedule, and the connector stops working at that moment.
2. **Open the form.** Go to **Organization settings > Claude Tag**. Under **Claude's access**, select the **Claude's connectors** tab, click **Add**, and select **Custom connector**. For a host that isn't on that tab yet, the connector is on in every workspace and channel once you save it.
3. **Name the connector** and set **Credential type** to **AWS SigV4**.
4. **Fill in the AWS fields:**

| Field | Value |
| :- | :- |
| Access key ID | The IAM user or role access key, for example `AKIAIOSFODNN7EXAMPLE` |
| Secret access key | The secret that matches that key |
| Session token | Optional; needed only for temporary STS credentials |
| Allowed websites | The service endpoint host, for example `s3.us-east-1.amazonaws.com` or `lambda.us-east-1.amazonaws.com` |

5. **Save the connector.**

If you chose STS credentials, plan for rotation. You rotate by re-entering all three values: the access key ID, the secret access key, and the session token.

Storing an access key doesn't lift Claude Tag's other AWS restrictions. The limits on Amazon ECR and AWS CodeArtifact, and the limits on object names, apply to a connector with a stored access key as well, so review them if Claude will work with those services or with named objects.